**Q: Quick check on the Zoom Meeting SDK for Windows: calling `Join` hands me back the meeting status, correct?**

Not quite. `Join(JoinParam&)` returns an `SDKError`, not a `MeetingStatus`. In the Windows reference of the partner-built Zoom plugin (Anthropic's knowledge-work-plugins repository), four `IMeetingService` methods share that `SDKError` return type: `SetEvent(IMeetingServiceEvent*)` sets the meeting callback, `Join(JoinParam&)` joins a meeting, `Start(StartParam&)` starts one, and `Leave(LeaveMeetingCmd)` leaves it.

The status has its own method. `GetMeetingStatus()` returns a `MeetingStatus`, with values such as `MEETING_STATUS_IDLE` for no meeting and `MEETING_STATUS_CONNECTING` for connecting. For details about the meeting, `GetMeetingInfo()` returns an `IMeetingInfo*`.